`runner.next_message` steps the Claude API's Ruby SDK tool runner (beta) by one turn, which makes it the basis for intercepting tool errors. Call it in a loop and exit on nil. Then take `runner.params[:messages].last`, verify that its `:role` is `:user` and its `:content` is an Array, and search for `:tool_result` blocks with `:is_error` set. Raising stops the loop, while logging and continuing leaves the error for Claude to handle. Break once `stop_reason` is anything other than `:tool_use`.

```ruby
loop do
  message = runner.next_message
  break unless message

  tool_results = runner.params[:messages].last

  if tool_results && tool_results[:role] == :user && tool_results[:content].is_a?(Array)
    tool_results[:content].each do |block|
      if block[:type] == :tool_result && block[:is_error]
        raise "Tool failed: #{block[:content]}"
      end
    end
  end

  puts message.content
  break if message.stop_reason != :tool_use
end
```